A solo maintainer is preparing an update to a Windows kiosk app that embeds Zoom meetings. He is reviewing what happens when a meeting ends or the app closes, and wonders what else to look at before publishing.

The Zoom plugin's Meeting SDK Windows runbook, in Anthropic's knowledge-work-plugins repository, covers this under "Confirm Cleanup + Upgrade Posture." The app should leave the meeting and release SDK resources cleanly. It should remove listeners and subscriptions during component or app teardown. Before release updates, the team should re-check Zoom's quarterly version enforcement windows. The maintainer confirms that his shutdown path leaves the meeting, frees the SDK's resources and unregisters every listener, and he looks up the current quarterly enforcement window before shipping the update.